"Admin API" refers to an API that serves two kinds of Claude organization with a different list of objects for each. In a Claude Console organization, used for building with the Claude API, the list is members, workspaces and Developer API keys. In a Claude Enterprise organization, used for Claude apps such as claude.ai, the list is members and groups. Members appear on both lists, while the other objects differ.